The common Zoom OAuth scopes listed in the Zoom plugin's authentication guide, in Anthropic's knowledge-work-plugins repository, come in four read and write pairs. A scope is a permission that an app requests.

| Scope | Description |
|---|---|
| `user:read` | Read user profile |
| `user:write` | Update user profile |
| `meeting:read` | Read meeting data |
| `meeting:write` | Create/update meetings |
| `recording:read` | Access recordings |
| `recording:write` | Manage recordings |
| `phone:read` | Read Zoom Phone data |
| `phone:write` | Manage Zoom Phone |